Claude decides when to invoke a custom skill by reading a piece of text of up to 1,024 characters, so that text should clearly cover both the skill's function and the situations that call for it. The text is the value of `description`, a required field in the YAML frontmatter of skill.md. This one names the job and the materials it applies to:

```yaml
description: Apply Acme Corp brand guidelines to presentations and documents, including official colors, fonts, and logo usage.
```